**How `EnvironmentWorker` opens store directories to the file tools**

`allowed_roots` is the file tools' list of permitted directories, and `EnvironmentWorker` extends it with every memory store directory it downloads for a self-hosted Claude Managed Agents session. As a result, the agent works on memories through the ordinary `read`, `write`, `edit`, `glob` and `grep` tools. A store attached with `access: "read_only"` goes into `read_only_roots`. The access level is chosen in the session's resources at creation:

```python
resources=[{"type": "memory_store", "memory_store_id": ..., "access": "read_only"}]
```